**Q: Does the mcpdo background process keep a log history? I want yesterday's output.**

It keeps a log, but not a history across restarts. In MCP Inspector v2, the mcpdo daemon (`mcpdod`) sends its stderr to `mcpdod.log`, a file with mode `0600` in the daemon directory, which defaults to `~/.mcp-inspector`. That file is recreated each time the daemon starts, so it reflects only the latest start.

Restarts happen without much ceremony. The daemon exits by itself about 60 seconds after its last connection closes, and the next mcpdo command that needs it starts a new one automatically. Yesterday's output is therefore still in `mcpdod.log` only if no daemon has started since. To keep the contents, copy the file before running a command that could start the daemon again.